Several passages in a document may touch on a question, yet some support the answer better than others. If surfacing the best-fitting quote matters to your application, Anthropic's evaluations favor the built-in mechanism over prompt wording alone: it is significantly more likely to select the most relevant quotes. The built-in mechanism is the Claude API's citations feature, which returns the exact passages behind Claude's claims and is enabled on each document.